# How to give an MCP App card Claude's borders and font files

These steps are for a developer whose MCP App, a widget displayed in a sandboxed iframe, already renders in Claude and uses the TypeScript package `@modelcontextprotocol/ext-apps`.

**1. Allow the font origin on the server.** In the UI resource's metadata, set `_meta.ui.csp` to `csp: { resourceDomains: ["https://assets.claude.ai"] }`. `applyHostFonts` can't load Claude's `@font-face` files without that entry. The same list feeds `script-src` and `style-src`, so add nothing to it that you wouldn't trust with executable code.

**2. Apply the host context in the widget.** Claude sends the theme, style variables and font rules during `connect()`:

```ts
import {
  App,
  applyDocumentTheme,
  applyHostFonts,
  applyHostStyleVariables,
  type McpUiHostContext,
} from "@modelcontextprotocol/ext-apps";

function applyHostContext(ctx: Partial<McpUiHostContext>) {
  if (ctx.theme) applyDocumentTheme(ctx.theme);
  if (ctx.styles?.variables) applyHostStyleVariables(ctx.styles.variables);
  if (ctx.styles?.css?.fonts) applyHostFonts(ctx.styles.css.fonts);
}

const app = new App({ name: "my-app", version: "1.0.0" });
app.addEventListener("hostcontextchanged", (changed) => applyHostContext(changed));

await app.connect();
const initial = app.getHostContext();
if (initial) applyHostContext(initial);
```

The listener is registered before connecting so that an early update isn't missed.

**3. Read the variables in CSS.** `applyHostStyleVariables` has now placed every variable on `:root`, and rules can name them directly through `var()`:

```css
.card {
  border: var(--border-width-regular, 0.5px) solid var(--color-border-primary);
  border-radius: var(--border-radius-md, 8px);
}
```

The card's line thickness comes from `--border-width-regular`, its line color from `--color-border-primary`, and its corner rounding from `--border-radius-md`. The values `0.5px` and `8px` apply when no host has defined the width and radius variables.